Rashid administers developer tooling for a large engineering organization. He asked each team to commit settings that keep Claude from opening generated files, but some repositories never got them, and anyone can edit the ones that did.

Claude Code offers a stronger placement. `Read` deny rules, the entries in `permissions.deny` that block Claude from opening matching files, can be set in managed settings. Rules placed there apply to everyone, are enforced in every session on the machine, and cannot be overridden by user or project settings. Rashid sets a rule such as `Read(./**/*.generated.*)` at that scope.

The other placements cover less. A committed `.claude/settings.json` reaches people working in that repository, and `.claude/settings.local.json` reaches only one person. One limit of deny rules remains: a Bash search such as `grep -r` or `find` over a directory with denied files includes them in its output.